# Reference card: three config types and their `type` values

Several configuration objects in the TypeScript Agent SDK carry a literal `type` field. This card covers the values `"sdk"`, `"claudeai-proxy"` and `"local"`.

## `"sdk"`

`McpSdkServerConfigWithInstance` configures an MCP server that runs in-process. Its optional `tools` field holds `McpServerToolPolicy` entries, and each entry picks one of the server's tools by name and assigns a permission policy to calls to it. Using the list takes Agent SDK v0.3.301 or later together with Claude Code v2.1.301 or later.

## `"claudeai-proxy"`

`McpClaudeAIProxyServerConfig` has three required fields. Besides the literal, it holds two strings, `url` and `id`.

```typescript
type McpClaudeAIProxyServerConfig = {
  type: "claudeai-proxy";
  url: string;
  id: string;
};
```

## `"local"`

`SdkPluginConfig` describes a plugin for the SDK to load rather than an MCP server.

```typescript
type SdkPluginConfig = {
  type: "local";
  path: string;
  skipMcpDiscovery?: boolean;
};
```

Only local plugins are currently supported, so `'local'` is mandatory. The `path` string identifies the plugin's directory, and its allowed form depends on timing:

| When the plugin loads | Form of `path` |
| :- | :- |
| At session start | Absolute, or relative to the `cwd` option |
| Mid-session through `addPlugins` | Absolute only |

An entry such as `{ type: "local", path: "./my-plugin" }` therefore works in the `plugins` list at startup. Loading the same plugin through `addPlugins` requires the form `{ type: "local", path: "/absolute/path/to/plugin" }`.